**Two `stop_grace_period` values and the timeouts they exceed**

`stop_grace_period` takes a different value for the proxy and the client in the Compose file of a Claude Enterprise MCP tunnel, and each value is longer than that service's own shutdown setting.

```yaml
  mcp-proxy:
    # Longer than shutdown_timeout in the proxy config
    stop_grace_period: 35s

  tunnel-client:
    # Longer than drain_timeout in the client config
    stop_grace_period: 70s
```

The reference configs use `shutdown_timeout: 30s` in `config/mcp-proxy.yaml` and `drain_timeout: 60s` in `config/tunnel-client.yaml`, both below the matching grace period.